A production app and a side prototype in the same Claude Console organization pull from the same pool when that organization is linked to a Claude Max, Ultra, or Team plan, because every covered product shares the included credit balance. To bound what the prototype can spend, move it into a workspace of its own. The control that enforces the cap is that workspace's spend limit.